A backend developer extracts invoice fields with Claude by ending her prompt with "reply in JSON only", then strips stray sentences with regular expressions. Tool use offers another route to JSON output. The evaluation answers in the Claude Cookbook guide "Retrieval augmented generation" (July 2, 2024, written for Claude 3-era models) set three requirements:

1. Provide a single tool.
2. Set the `tool_choice` parameter to explicitly instruct the model to use that tool.
3. Write the tool's name and description from the model's perspective.

She would pass one tool in the `tools` parameter, name it for the action the model takes, such as `record_invoice`, describe it in the same terms, and point `tool_choice` at it. General JSON formatting guidance does not replace this setup. In the recorded evaluation, the Claude 3.5 Sonnet judge marked a Claude 3 Haiku answer incorrect for omitting these three points.